Five of the advanced options of `ZoomMtg.init()` in the Zoom Meeting SDK Web Client View are booleans. `debug` enables debug logging, `patchJsMedia` auto-applies media fixes, `disableCORP` disables web isolation and `leaveOnPageUnload` cleans up automatically when the page closes; these four default to `false`. `isShowJoiningErrorDialog` shows an error dialog when a join fails and defaults to `true`. The initialization example in the Zoom plugin's `zoom-meeting-sdk-web-client-view` skill sets two of them like this:

```javascript
ZoomMtg.init({
  leaveUrl: '/meeting-ended',
  patchJsMedia: true,
  disableCORP: !window.crossOriginIsolated
});
```